The systems administrator of a university robotics lab installs software on the lab's remote build servers by hand. In late December 2026, students' laptops were about to update, and she wanted their remote coding sessions on those servers to keep starting.

Claude Desktop v20.3155.1 (2026-12-24) changed the Claude Code version that SSH hosts need to 2.1.358. An SSH host is a remote machine on which a Code session runs over SSH. The SSH helper stayed the same as in 19.39161.1. Administrators who install Claude Code on SSH hosts themselves, or serve it from their own mirror, had to add 2.1.358 before computers updated. Until they did, sessions on those hosts might not start. She therefore installed Claude Code 2.1.358 on the servers first. Version 20.24353.0 (2027-01-05) later raised the requirement to 2.1.359.